**What each Compliance Access Key scope unlocks in the directory**

`read:compliance_user_data` and `read:compliance_org_data` divide the Claude Compliance API's preference, role and group endpoints between them.

| Scope | Endpoints |
| --- | --- |
| `read:compliance_user_data` | User preferences (beta, Claude Enterprise only), group members |
| `read:compliance_org_data` | List or get roles, list or get groups |

One scope does not stand in for the other: a user preferences request fails with 403 Forbidden when the key lacks `read:compliance_user_data`. Going from the group list down to each group's members crosses both rows, so that job needs a Compliance Access Key created with both scopes.